**Replacing a training spreadsheet with an API call**

A developer on a learning-and-development team is building a dashboard of staff training. Today, employees report in a shared spreadsheet which Claude Academy courses they have taken, and the sheet is always out of date. The company is a Claude Enterprise organization.

The Admin API can supply this data directly. Claude Enterprise organizations can use it to read Claude Academy enrollments: which members took which courses, and who completed them. The dashboard can then separate people who took a course from those who finished it.

Access requires an Enterprise Admin API key that has the `read:academy` scope, a scope being a permission attached to the key. One restriction applies: the endpoint isn't available to organizations with HIPAA readiness enabled. The developer confirms that setting before building, then connects the dashboard using a key with that scope.